An engineer at a young travel-booking company keeps a list of questions about building on Claude that she would like to put to people at Anthropic. Her company is a member of Anthropic's founder program, and she asks whether there is a regular chance to do that live.

Claude Startups members can attend Applied AI sessions. These are live group sessions in a webinar format, held every other week. Each session covers a topic and includes an AMA, an ask-me-anything period, with Anthropic's Applied AI team, which is where she could raise her questions. The format is a group one, shared with other members. To attend, she registers through a link that members get in two places: by email and in the Claude Startups portal.